**Which listed models AWS may process in any region**

An administrator picking models for a third-party (3P) deployment of Claude Desktop can tell from a label which choices allow AWS to handle requests in any region. The label sits on named Claude models, which v20.12914.0 added on 2026-12-31 to Setup's model list and, for Amazon Bedrock outside the US, to the Enterprise Admin Console. Anyone on AWS GovCloud, Bedrock Mantle, or single-region Vertex AI sees no names. The any-region marker reads (global).